Resource discovery in MCP Apps, the Model Context Protocol extension described in SEP-1865 (created 2025-11-21), works through tool metadata. A UI resource is a predeclared interface addressed with the `ui://` URI scheme, and a tool points to its UI resource in its metadata. That reference is what associates the interface with the tool. The current MCP specification, not the SEP, holds the authoritative requirements.